A `vault_credential_validation` object comes back from the `mcp_oauth_validate` endpoint in Claude Managed Agents (beta), which examines an `mcp_oauth` vault credential. `mcp_probe` holds the MCP handshake step that failed, and `refresh` holds the outcome of the attempted refresh. In this example the `initialize` step received a 401 and no refresh token was available:

```json
{
  "type": "vault_credential_validation",
  "credential_id": "vcrd_01ABC...",
  "vault_id": "vlt_01XYZ...",
  "validated_at": "2026-04-29T17:12:00Z",
  "has_refresh_token": false,
  "status": "invalid",
  "mcp_probe": {
    "method": "initialize",
    "http_response": {
      "status_code": 401,
      "content_type": "application/json",
      "body": "{\"error\":\"invalid_token\"}",
      "body_truncated": false
    }
  },
  "refresh": {
    "status": "no_refresh_token",
    "http_response": null
  }
}
```